Lucía freelances on integrations for small retailers and has only a few spare hours. She has been posting thoughts about Model Context Protocol (MCP) tool results on her own blog, where nobody involved seems to see them, and wants to know where the real conversation happens.

The MCP Core Primitives Working Group offers three entry points. It holds a Working Session every week, lasting 60 minutes, for technical discussion and proposal review; the meetings are listed on the community calendar at https://meet.modelcontextprotocol.io/tag/core-primitives-wg. Proposals are developed on GitHub in the `modelcontextprotocol/core-primitives-wg` repository. The group's Discord channel is `#core-primitives-wg`.

With her limited time, Lucía can read the proposals in the repository, post her observations in the Discord channel, and set aside one hour in a week when she can attend a session.